The five skills of the shopping agent in Claude for commerce, an open-source blueprint for commerce agents on Claude, load on demand. They are search and discovery, purchase research, planning toward a goal, customer care, and memory and personalization. Not every instruction is packaged as a skill, though. The system prompt carries the rules that the agent needs on most turns, such as grounding, cart and checkout semantics, and presentation.